Researching what to put in a deck took sales and marketing teams more time than making the deck, even though those teams relied heavily on presentations. This finding came from a presentation software company digging deeper into those teams' needs, and it lay behind the company's move toward sales enablement. The company was Tome, and its Head of AI, Ves Stoyanov, described the realization in an Anthropic customer case study.